A workload can have Workload Identity Federation fully configured and still call the Claude API with its old static key, with no warning. Federation is meant to replace that key with short-lived tokens derived from your identity provider, but the Anthropic SDK takes the first credential in its precedence order, and the API key variable comes before the federation tiers. The fix is to check shell profiles, CI secrets and the container environment and clear any leftover `ANTHROPIC_API_KEY`.